Reviewing a drafted product requirements document (PRD) is easier to start when the reader knows which parts deserve attention first. Claude Cowork can point those parts out if the user asks it to flag uncertainty. The wording to append to the PRD prompt is "flag anything you're not confident about", and the flagged items become the starting point for the user's review of the draft.